**Q: What do the dots mean in the first argument of `option.WithJSONSet()`? Anthropic Go SDK.**

That argument is an sjson path, written in the syntax of the tidwall/sjson library, and the dots step down into nested objects of the JSON request body. This lets you set an undocumented field below the top level. The `Foo` types in this example are made up for illustration and are not part of the SDK:

```go
params := FooNewParams{
	ID: "id_xxxx",
	Data: FooNewParamsData{
		FirstName: anthropic.String("John"),
	},
}
client.Foo.New(context.Background(), params, option.WithJSONSet("data.last_name", "Doe"))
```

Only a first name is set on `Data` in these params. The path `data.last_name` places a `last_name` key with the value `Doe` inside the body's `data` object.